A hospital training coordinator has a 40-slide onboarding presentation that has lived as a PowerPoint file for years. She wants Claude's help revising it, and she assumes she must paste everything into a chat and start over with a new deck.

She doesn't have to. Claude Slides builds a deck in a conversation with Claude and opens it beside that conversation, but when a deck is already a PowerPoint file, Claude can work inside PowerPoint itself. That route fits her, because the presentation exists and she wants to keep it in the program where it was made. The Claude Academy tutorial Building a PowerPoint with Claude covers how to work this way, and it's the place for her to begin.